A graduate student named Tomasz enables several plugins on his claude.ai account for writing, but he wants none of them in the terminal where he runs Claude Code on simulation code.

Claude Code v2.1.273 or later has a switch for this. He adds it to his user settings file, `~/.claude/settings.json`:

```json
{
  "syncClaudeAiPlugins": false
}
```

With `false`, Claude Code stops downloading the plugins enabled for his claude.ai account and stops loading those already in `~/.claude/plugins/synced/`. Because he set the key in user settings, Claude Code also moves the existing ones to `~/.claude/plugins/.trash/`. The same move happens when the key is in managed settings, which an organization deploys.

The key works in user, local (`.claude/settings.local.json`) or managed settings, and in files passed with `--settings`. A project's `.claude/settings.json` is outside its scope.